Ownership of the five stages in Thinh Le's Harness Loop, a Claude marketplace plugin, is divided among five role agents. UI design (stage 1) falls to the `designer`, technical design (stage 2) to the `architect`, and writing (stage 3) to the `builder`. Review, the fourth stage, is assigned to the `reviewer`, while the fifth and final stage, verification, goes to the `verifier`.